Renaming `mcp-tunnel-token` or `mcp-tunnel-cert` is allowed in a manual MCP tunnel install (Claude Platform, research preview); renaming the keys inside them is not. The Helm chart looks for the Console-issued token under `tunnel-token`, and for the server certificate and its private key under `tls.crt` and `tls.key`. Whatever the two Secrets end up being called, the chart learns the names from `external.tunnelTokenSecretName` for the token and `external.serverCertSecretName` for the certificate.